# Build for Rebuilding

"The Claude Code guide for startups," written by Michael Segner and dated August 20, 2026, draws five operating principles from interviews with more than a dozen fast-growing companies. The fourth is "Build for rebuilding." Its premise is that model capability keeps shifting underneath these teams, so they treated very little as permanent. Groundbreaking features and critical scaffolding were discarded the minute they became sunk costs, and the guide reports that many of the companies regarded this constant rebuilding as part of their competitive advantage.

Three accounts give the rule different emphases.

For Clay, rebuilding is a way of learning. Kareem of Clay said the company builds a thing, builds it again, and builds it again, and that on the fourth build the team knows everything that's needed and gets it right. In his words, "we don't necessarily throw away things. We just rebuild it: and this time with more clarity."

At Harvey, new model capabilities forced the change. Niko Grupen, Harvey's Head of Applied AI, spoke at a Code with Claude event in May 2026 about how each wave of capabilities (emergent reasoning, agentic automation, planning and orchestration) required a full re-architecture of the platform. He said Harvey could not have those capabilities in its platform if it had been unwilling to scrap the architecture and "go agent native."

Commure's Tanay Tandon addressed when a rebuild ends: "A rebuild isn't done when the new path ships. It's done when the old path is gone." He added that teardown, the removal of the old code, always lost the prioritization fight before, since it is tedious and ships no features.